Rafael finished building a set of access for his support team in the Claude Tag admin settings, then asked Claude in Slack to use it. Nothing had changed, in any channel, and he started to doubt the credentials.

The missing step is placement. A Claude Tag bundle applies nowhere until someone adds places to it. A place can be **Slack** (every connected workspace and channel), one workspace, one channel, or a group of channels matched by name.

Rafael can work from either side. He can open the bundle's own page on the **Bundles** tab and add places there, or he can open a workspace's or channel's page on the **Channels** tab and add the bundle to it. An Owner or a Claude Tag admin can choose places, though attaching by channel name needs an Owner. Afterward he should test in a new top-level thread.